A graduate student writing a paper on automation in the power sector wants one real example of a big utility-scale company handing routine safety paperwork to a language model. She needs to know who did it, with what, and for which job.

AES fits. It is a global energy company, and Anthropic's case study lists it as a large company located in North America. AES uses Claude on Google Cloud to automate its internal safety audits. The case study names the product as the Claude Platform and the partner as Google, which means AES reaches Claude through Google Cloud. AES connects this work to its mission of transforming the future of energy. For her paper, the student can cite AES as a company that applied Claude's natural language processing to a specific internal process: safety auditing.